Grouping sessions by owner, organization, or `product_surface` works for both session families in Anthropic's Compliance API, since both report those values. Status and `scheduled_task_id` are reported for cloud sessions through the list endpoint, together with timestamps; that set is remote session metadata. Workspace, `created_at`, `updated_at`, and an owner given as `user.id` plus email address come from the list and retrieve endpoints for sessions on users' machines. That second set, which carries no `status`, is local session metadata.